Nothing came out of the prompt cache, and each run of a 20-issue triage job cost $4.24 USD on average, with the three runs between $4.12 USD and $4.47 USD. Disabling caching altogether was cheaper for the same work. Anthropic obtained this result on Claude Sonnet 5 with the 5-minute cache on August 18, 2026, and a re-run landed at $4.28 USD. The cause was a 25-token status line placed at the very start of the system prompt.